**I'm writing an admin script for our Claude Code setup, and I want to switch our managed settings mode and reorder our RBAC Groups at the same time. I figured that means two separate calls, one for each change. Is that how it works?**

One call is enough. The Update Claude Code Managed Settings Configuration endpoint, in the beta organization section of the Claude API, handles both changes:

```
POST /v1/organizations/claude_code/managed_settings/configuration
```

This endpoint changes the organization's Claude Code managed settings mode, the RBAC Group order, or both, in one atomic write. Your script can therefore make the mode switch and the reordering together as a single write. It can also change only the mode or only the order. A GET request to the same path retrieves the mode and the order.